**Can I hit publish on our Linked billing app tonight just to get into the review queue, then keep polishing while Anthropic looks at it? Our organization pays by invoice, if that matters.**

It matters a lot, because there's no queue for you. Anthropic doesn't review Linked billing apps from organizations with invoiced billing, those that Anthropic invoices for API usage instead of selling prepaid credits. The app is live the moment you publish it.

Live means the **Active** status in the Claude Console: any eligible customer can link, not only your test users, and a spend cap on the approval page becomes optional instead of required at $50 USD or less. Publish only when you're ready for that. Linked billing is part of Claude Platform OAuth, which is in beta.